Sonnet pricing on Claude Platform is the same for input and output across three releases: Claude Sonnet 5, Claude Sonnet 5.5 (the previous Sonnet, still served) and Claude Sonnet 5.6 (the current Sonnet). Each charges $2 per million tokens (MTok) of input and $10 per MTok of output, and each has a 1M context window with 128K max output. Cache reads are the one price that Sonnet 5.5 changed from Sonnet 5: they cost $0.10 per MTok on Sonnet 5.5, and Sonnet 5.6 keeps that rate.